A first apply affects the two Claude Tag settings resources in Terraform differently. For `anthropic_beta_claude_tag_slack_workspace`, it always clears the omitted settings among `enabled`, `instructions`, `model`, `environment_id` and `guest_policy`. For `anthropic_beta_claude_tag_slack_channel`, it clears them if the channel is already set up. The plan warns about the clearing but doesn't list the stored values, so import the channel or workspace first to see and keep them. The API is in beta for Claude Enterprise organizations only.